**Claude Desktop on Amazon Bedrock keeps starting new sessions on an `eu.` model. I expected the `global.` one. Why, and how do I flip it?**

That ordering came with Claude Desktop v19.39161.7 (December 21, 2026) for third-party deployments on Amazon Bedrock. It changed new sessions so that they start on a current model that has a geographic profile, such as `eu.`, ahead of a model that has only `global.`. The preference applied when the session had no saved model, `inferenceModels` was unset, and the app got AWS's model list.

To have sessions begin on a `global.` model, set `inferenceModels` and put that model first in the list. Position matters here: the instruction was to list it first.